Two lines of output sit in Ravi's terminal, and he is unsure what they prove. He supports a design agency's computers and wants to know which kinds of content one Mac sends from Claude Desktop on third-party (3P) to the agency's OpenTelemetry collector. He sent `Run this command: echo laptop1-capture-check` in a new task, then searched the stored logs on the collector's host:

```bash
grep -rohE '(prompt|tool_input)"[^}]*laptop1-capture-check' \
  /var/log/claude-otlp | sort -u
```

The first word of each line names the answer. Content capture is set by category in the `otlpContentCapture` key. A line that starts with `prompt` shows that the `userPrompts` category is on, so the device sends what people type. A line that starts with `tool_input` shows that `toolDetails` is on, so it sends the inputs of Claude's tools. Ravi has one line of each, meaning both categories are on.